Date-format versions identify releases of Anthropic's pre-built Agent Skills on the Claude API; `20251013` shows the pattern. Anthropic puts out new versions of these Skills as updates are made. A Messages API request that specifies an exact date version in its `container` entry gets stable behavior, while one that omits `version` or sets `"latest"` uses the newest. The value is always a string, so quote it in JSON or YAML even though it looks like a number.